Suppose an administrator has overridden only one model group's request rate on a Claude workspace. What governs the rest? The organization's limits do: they apply to that group's other limiters and to every group that was never overridden, so none of those groups is uncapped. The Rate Limits API expresses this by omission. In the default output of `/v1/organizations/workspaces/{workspace_id}/rate_limits`, untouched groups don't appear in `data` and untouched limiter types don't appear in `limits[]`, since both are inherited from the organization.